**Claude Cowork becomes Claude**

Claude Cowork is now just Claude, according to Anthropic's Claude for Financial Advisors page. The stated result is that users don't have to choose where to get work done. The update is rolling out to Pro and Max plans, with more plans to follow. Users on a different plan will be walked through the update in the product.